**Q: How much reviewing of the drafts does grow-pipeline expect from me? And what if my email isn't connected?**

In the outreach step of `grow-pipeline`, a skill in Anthropic's Small Business plugin, you read message one in full, skim the shape of the rest of the sequence, and then edit. The skill expects edits. Every correction you make folds back into the voice profile, the shared record of your writing style that `outreach-composer` drafts from, so the same fix does not have to be made twice.

Without a mail connector (Gmail or Microsoft 365), the whole outreach step runs draft-only. The messages are formatted so you can paste them anywhere and send them yourself.